`tool_choice` in the Claude Messages API can force a call to a named tool. In a RAG (Retrieval-Augmented Generation) application whose tool returns `search_result` blocks, forcing the call makes the retrieval step run every time. This Python SDK example uses `claude-opus-5`, and `knowledge_base_tool` is a tool definition named `search_knowledge_base`.

```python
response = client.messages.create(
    model="claude-opus-5",
    max_tokens=1024,
    tools=[knowledge_base_tool],
    tool_choice={
        "type": "tool",
        "name": "search_knowledge_base",
        "disable_parallel_tool_use": True,
    },
    messages=[{"role": "user", "content": "How do I configure the timeout settings?"}],
)
```